Moving a Claude Security scan on Amazon Bedrock away from `us-west-2` may take more than one edit. When the target region uses a prefix other than `us.`, that prefix has to be replaced in the `default_sonnet_model` value, in the `default_opus_model` value, and in the IAM role's policy, where it appears in `arn:aws:bedrock:*:*:inference-profile/us.anthropic.claude-*`. The region itself is set by `aws-region` in the workflow's `aws-actions/configure-aws-credentials@v4` step, ahead of the Claude Security GitHub Action.